A sales operations lead at a software company has been told that her department might get an AI tool that works through whole tasks on its own. Before agreeing, she wants to hear from people in ordinary roles who already use one, and ideally from more than one kind of team.

Anthropic's customer Q&A "How Zapier's marketing and engineering teams use Claude Cowork to delegate real work" fits that need. It interviews three Zapier employees: Joe Stych, Head of Product Marketing; Larisa Cavallaro, AI Automation Engineer; and Matt Brown, Senior Manager of Influencer Marketing. Their three teams adopted Claude Cowork quickly after its launch and took it in very different directions. Stych uses it for homepage concepting, Cavallaro analyzed engineering bottlenecks with it, and Brown built an influencer marketing dashboard. The conversation was edited for length and clarity.